**What is "fallback credit" on Claude Platform, and do I have to do anything to get it?**

Fallback credit lowers the caching cost of retrying a refused request on another Claude model. Prompt caches belong to one model, so a retry writes the conversation to the fallback model's cache. With the credit, the part that was already cached is billed at the cache read price instead. That read price differs by model.

What you do depends on how you retry. Server-side fallback and client-side fallback apply the credit automatically. A retry that you write yourself redeems it by sending the token from the refusal. The retry remains a separate charge at the fallback model's prices, added to any charge for the refusal.